**When claude.ai or Cowork won't install a plugin built for Claude Code**

If claude.ai and Cowork refuse to install a Claude plugin altogether, look for a `bin/` directory at the top level of the plugin folder, since that blocks installation in both apps. Other extras are harmless by comparison. A plugin with language servers, output styles, per-user configuration prompts or dependencies between plugins still installs there, and those apps skip the parts. All of these, including executables in `bin/`, belong to the group of components that only Claude Code supports.